**`listOperationLogs`**

`listOperationLogs` is the Zoom Contact Center API operation that lists operation logs. It belongs to the Reports V2 (CX Analytics) tag in the endpoint inventory of the partner-built Zoom plugin (anthropics/knowledge-work-plugins).

```
GET /contact_center/reports/operation_logs
```

Its path differs from those of its neighbors. The other ten endpoints in the tag sit under `/contact_center/analytics/`, and this is the only one under `/contact_center/reports/`.